**Can a Claude API tool definition include sample calls?**

Yes. When a tool's inputs are format-sensitive, nested or partly optional, a developer can place sample input objects in the definition sent to the Claude Messages API. The samples go in an array named `input_examples`. One rule applies: no sample may break the tool's `input_schema`, so required parameters must be present.

```json
{
  "name": "get_weather",
  "description": "Get the current weather in a given location",
  "input_schema": {
    "type": "object",
    "properties": {
      "location": { "type": "string", "description": "The city and state, e.g. San Francisco, CA" },
      "unit": { "type": "string", "enum": ["celsius", "fahrenheit"] }
    },
    "required": ["location"]
  },
  "input_examples": [{ "location": "San Francisco, CA", "unit": "celsius" }]
}
```